**Invoked skill bodies after compaction in Claude Code**

Invoked skill bodies are added back to the Claude Code context after compaction, subject to two token limits: one per skill and one total. A skill larger than the per-skill cap is truncated to fit. Once the total budget is exceeded, the oldest invoked skills are dropped first. Truncation keeps the start of the file, so the most important instructions belong near the top of `SKILL.md`.